**Recognizing a web tool field in another language's code**

Reading Go or C# code for Claude Managed Agents (beta header `managed-agents-2026-04-01`), you may meet `Configs`, `BlockedDomains` or `UserLocation`; in Java or PHP code, `blockedDomains` or `userLocation`. These are the same settings that Python writes with underscores. Java and PHP join the words and capitalize from the second word on, while C# and Go capitalize the first word as well. The underlying names are `configs`, `allowed_domains`, `blocked_domains`, `allowed_hosts`, `user_location` and `max_content_tokens`.